**For my tests I've been hand-writing code to compare Claude responses field by field in Ruby, since I figured `==` only checks object identity. Is there an easier way, and can I dump them to JSON?**

You can use `==` directly. Response and parameter objects in the Anthropic Ruby SDK inherit from `Anthropic::Internal::Type::BaseModel`, which defines equality structurally. If two API calls return the same values, comparing their responses with `==` gives true.

The same base class covers conversion, with helpers such as `#to_h`, `#deep_to_h`, `#to_json`, and `#to_yaml`. Call `#to_json` on a response for your JSON dump. For inspection while debugging, `BaseModel` also supports pretty-printing of both instances and the classes themselves.